An application that wants to show people a readable account of Claude Fable 5.2's reasoning can ask the Messages API for summaries. The text that comes back in the `thinking` field is meant purely for display, so parsing code carried over from Claude Opus 4.8 or an older Claude Opus model should not give it any other role. Requesting the summaries takes one setting: give `thinking.display` the value `"summarized"`.